"Can I swap the old turns for a recap and keep the same conversation?" asks the developer of a chess-coaching app, whose students review games for weeks in one message thread on the Claude Messages API.

No. A message thread is append-only, so its earlier turns can't be replaced with a summary. Threshold compaction (beta, header `compact-2026-01-12`) still helps: with the `compact_20260112` edit, `pause_after_compaction` set to `true` and no `instructions`, the API writes a summary into a `compaction` block when input tokens reach the trigger, then stops.

The API stores neither that response nor the messages of the request that produced it. A continue request from that response's `id` therefore returns a 404 error. The coaching app instead creates a new thread whose first message is an `assistant` message holding the `compaction` block. Threads support this on the Claude API, Claude Platform on AWS, and Claude in Microsoft Foundry.